# Tests as specification: parsing Managed Agents usage in Python

A short test file can pin down how your Python code treats the `usage` field of a Claude Managed Agents (beta) session. That field is cumulative and covers token counts, server tool use, active time, and tracked list cost. The C# and Go SDKs name it `Usage`. Build the fixture from a session fetched after it went idle, because that is when the latest totals can be read.

```python
from decimal import Decimal

USAGE = {
    "input_tokens": 1200,
    "output_tokens": 900,
    "cache_read_input_tokens": 45000,
    "cache_creation": {
        "ephemeral_5m_input_tokens": 6000,
        "ephemeral_1h_input_tokens": 0,
    },
    "list_cost": {"amount": "64", "currency": "USD"},
    "server_tool_use": {"web_search_requests": 2, "web_fetch_requests": 0},
}

def dollars(usage):
    return Decimal(usage["list_cost"]["amount"]) / 100

def input_side_tokens(usage):
    return (usage["input_tokens"]
            + usage["cache_read_input_tokens"]
            + sum(usage["cache_creation"].values()))

def test_amount_is_cents():
    assert dollars(USAGE) == Decimal("0.64")

def test_cached_input_is_included():
    assert input_side_tokens(USAGE) == 52200
```

The first test guards against a hundredfold error. `list_cost.amount` is a string of whole cents, so `"64"` in USD means 64 cents of consumption priced at public list rates.

The second test exists because `input_tokens` counts only uncached input across all model calls. Tokens read from the prompt cache sit in `cache_read_input_tokens`, and cache-creation tokens sit in `cache_creation`, broken down by cache lifetime. `output_tokens` is the total output across all model calls.

One test is deliberately absent: nothing asserts a fetch count from `web_fetch_requests`. Web fetch is unmetered and has no per-request charge, so the field reads `0` however many fetches the agent made. Its neighbor `web_search_requests` does carry information, since each web search request is priced into list cost.